**Two ways that Claude Code analytics counts lines**

Claude Code analytics has one line count taken from accepted edits and another taken from merged pull requests. They follow different rules.

*Lines of code accepted* appears in the Claude Console's Claude Code dashboard for API customers, and the Team and Enterprise dashboard defines it the same way. It totals the lines that Claude Code's Edit and Write tools added or removed in accepted edits. Rejected suggestions are left out, and deleting a line afterward doesn't lower the total.

*PR attribution* belongs to contribution metrics, a public beta for Claude for Teams and Claude for Enterprise. It covers github.com repositories, leaves out usage through the Claude Console API or third-party integrations, and isn't available with Zero Data Retention or customer-managed encryption keys. Attribution compares the lines a merged PR added with Claude Code sessions that edited the same files. Changes to letter case, quote style or extra whitespace don't break a match, but a line that developers rewrote by more than 20% earns no attribution.

Attribution also skips files whose name or path looks auto-generated. Examples include:

- Lock files such as package-lock.json, yarn.lock and Cargo.lock
- Generated code such as Protobuf outputs, build artifacts and minified files
- The build directories dist/, build/, node_modules/ and target/
- Test fixtures such as snapshots, cassettes and mock data

The difference shows when a developer on a Teams plan accepts a 40-line edit and then heavily rewrites 10 of those lines before merging. All 40 remain in Lines of code accepted, while the 10 rewritten lines aren't attributed to Claude Code in the PR.